Two administrators at a secondhand-furniture marketplace share the job of handling flagged cases from their shopping assistant. To sort out who worked on which one, a developer opens the Google Cloud audit logs. The replies to cases are there, but no entry shows a case being viewed.

On Claude Models on Google Cloud (Anthropic managed), the Safety Cases API splits across two audit log types. The route that answers a case, `POST /v1/compliance/review/cases/{id}/respond`, goes to Admin Activity logs. The read routes go to Data Access logs:

```
GET /v1/compliance/review/cases
GET /v1/compliance/review/cases/{id}
GET /v1/compliance/review/notices
GET /v1/compliance/review/items/{id}
```

Data Access logs are off by default, which explains the missing entries. The developer has to turn them on to capture these reads, then look in Data Access logs for views and Admin Activity logs for responses.